Agent teams is a Claude Code feature for multi-agent collaboration, added in version 2.1.32 as a research preview. Anthropic's changelog for Claude Code, its agentic coding tool, warns that the feature is token-intensive. Using agent teams in that release requires this setting:

```
CLAUDE_CODE_EXPERIMENTAL_AGENT_TEAMS=1
```